**A short Python script for Claude Opus 4.6 on Bedrock's US endpoint**

Getting a reply from Claude Opus 4.6 through the US regional endpoint (CRIS) of Amazon Bedrock's `bedrock-runtime` starts with the SDK version. `pip install -U "anthropic[bedrock]<2"` installs the last major version before API version `2026-10-21`, which models numbered 4.6 or lower don't support on Bedrock and can reject with a 400 error. The script then needs a `us.` model ID and a client pointed at `us-west-2`. That client class is `AnthropicBedrock`:

```python
from anthropic import AnthropicBedrock

client = AnthropicBedrock(aws_region="us-west-2")

message = client.messages.create(
    model="us.anthropic.claude-opus-4-6-v1",
    max_tokens=256,
    messages=[{"role": "user", "content": "Explain recursion in one line."}],
)
```